`my-claude-deployment` is an example of a custom deployment name in Claude in Microsoft Foundry. A deployment is the model instance you call, and `model` carries its name. By default that name equals the model ID, such as `claude-sonnet-5-6`. A deployment created under a custom name in the Foundry portal must be called by that name, as in this Python example:

```python
import os
from anthropic import AnthropicFoundry

client = AnthropicFoundry(
    api_key=os.environ.get("ANTHROPIC_FOUNDRY_API_KEY"),
    resource="example-resource",
)

message = client.messages.create(
    model="my-claude-deployment",
    max_tokens=1024,
    messages=[{"role": "user", "content": "Hello!"}],
)
```